A skill for making Claude artifacts is written by Claude after you describe your process in a conversation. A skill is a saved set of instructions for one kind of work. Cover four things: where the notes or numbers come from, which kind of artifact you want, who reads it, and what you would check before sending. For example: "Make a skill for my Monday status deck. Pull last week's updates from [the tool], make a five-slide Claude Slides deck for the team leads, and check each number against its source before you finish."